**Install to entire organization with existing workspace installs**

**Install to entire organization**, the Slack option that installs the Claude app across an Enterprise Grid for Claude Tag, is still the right choice when some of the Grid's workspaces already installed the app on their own. Leave those installations in place and select the option anyway. Do not uninstall first: removing the Claude app from a workspace deletes that workspace's Claude data.